**Decision Guide: Matching a Subject to an Aiera Plugin Tool**

The Claude marketplace lists a plugin called Aiera, which opens Aiera's financial data APIs to its users. Live events, filings and company publications are the kinds of data that the listing names, and it adds that there is "much more." The guide below starts from a subject and points to the tools whose names cover it.

**When the subject is an event,** decide first whether it is a Third Bridge event. The plugin treats those separately, with `find_third_bridge_events` and `get_third_bridge_event`. Its other event tools are `find_events`, `get_event` and `get_upcoming_events`, and the last of these is the only one with upcoming events in its name.

**For a filing,** two tools apply. One is `find_filings`, named in the plural, and the other is `get_filing`, named in the singular.

**If the interest is an equity,** look to `find_equities` and `get_equity_summaries`. The plugin has no other tools with equities in their names.

**Where a watchlist is involved,** the choice lies between `get_available_watchlists` and `get_watchlist_constituents`. The first name refers to the watchlists that are available, and the second to the constituents of a watchlist.

A question can touch more than one subject. Someone interested in both upcoming events and filings, for example, would be looking at two separate groups of Aiera tools: `get_upcoming_events` in the event group, and `find_filings` with `get_filing` in the filing group.